**Q: Which date belongs in `onboarded_at` on a Claude API user profile? Can I just send the day?**

Send the moment the entity opened its account with your platform. For an `application` profile (an individual end-user), that is when the person signed up. For a `passthrough` profile (a company you resell Claude access to), it is when the company became your customer. A date alone won't do: `external_user_details.onboarded_at` must be a complete RFC 3339 timestamp, no more than 1 minute in the future.

```json
{
  "external_user_details": { "onboarded_at": "2026-02-10T14:30:00Z" }
}
```

The legacy `user-profiles-2026-03-24` and `user-profiles-2026-08-18` beta headers don't accept this object; `user-profiles-2026-08-18` takes the top-level `external_user_onboarded_at` instead.